**Where is the index of my repository?**

A developer who looks for a full index of their repository, or for a vector database that stores details about their source files, will find that Claude Code keeps neither. No whole-codebase indexing takes place, and information about the code is not placed in a vector store. The context for a task is gathered on the fly instead: Claude Code runs a search through the codebase and reads files as the need arises.